What needs editing when a conversation declined by a safety classifier in a Claude Message Batch (asynchronous Messages API processing) is resent to another model? The request's settings do, wherever they do not suit the model that will receive the retry, so each should be checked against that model. The message history needs less work, because one kind of content that might look like a candidate for removal is allowed to remain in it: thinking blocks.